**Case T-1050 (customer-support breakout)**

T-1050 is the tricky case in the customer-support breakout of `anthropics/agent-sdk-workshop`, the Python Claude Agent SDK workshop. The customer reports a duplicate charge and demands a refund. The account is past-due, however, so the two charges are a catch-up charge and the current charge, and both are legitimate. With a lazy prompt the agent issues a bad refund. A prompt that tells it to verify before acting leads to the correct explanation.